Amara, an on-call engineer, wants her workshop agent to face a noisy night: a few harmless notices, a couple of worrying ones, and one real emergency. Her own team ranks incidents from P1 to P4, so she started typing those codes into her sample data.

For the freeform breakout of Anthropic's Agent SDK workshop, those events belong in `alerts.json`, one of three files used by the `ops` tool category. Its `severity` field takes one of three values: `info`, `warning` or `critical`.

```json
[{"fired_at": "...", "service": "...", "severity": "info|warning|critical", "message": "..."}]
```

Each alert object also has `fired_at`, `service` and `message` fields. Amara drops her P codes, marks the harmless notices `info`, the worrying ones `warning`, and the emergency `critical`. The finished array goes into `02-breakouts/freeform/data`.